**Incident review (hypothetical): removing an allow entry opened up `POST`**

*Product:* Claude Tag API (beta, Claude Enterprise organizations only), Python SDK.

**Background.** A Claude Tag Bundle held one domain entry, a rule that allows or blocks Claude's network requests to named hosts. It was an allow entry for `status.example.com` with the default methods `GET`, `HEAD`, and `OPTIONS`. Because the entry named the host and allowed only some methods, Agent Proxy (Claude Tag's network layer) refused `POST` requests to it. The channel's environment, the sandbox that Claude works in, allowed the host on its own.

**What happened.** An admin who wanted to cut off the host ran this:

```python
client = anthropic.Anthropic()

deleted = client.beta.organization.claude_tag.bundles.domains.delete(
    "apr_01Tk7mWb4XcQ9dF2yLs8Vn3e",
    bundle_id="capp_011CZkZjLP1cWxj5EtMmdgbq",
)

print(deleted.bundle_domain_id)
```

The API confirmed with `{"type": "bundle_domain_deleted", "bundle_domain_id": "apr_01Tk7mWb4XcQ9dF2yLs8Vn3e"}`. Shortly afterward, `POST` requests to the host went through from a Slack thread that had been open since the morning.

**Why access grew.** With an entry gone, three things settle whether Claude reaches its hosts: the entries left behind, the credentials, and the environment. Here no other entry or credential matched, so the environment's network access setting applied, and it permitted the requests that the allow entry had been stopping. Deleting either kind of entry, allow or block, carries this risk.

**Why an old thread was affected.** Domain entry changes take hold in existing Slack threads as well as new ones, within about a minute.

**Action item.** Before any deletion, review the other entries, the Bundle's credentials, and the environment's setting for each host that the entry names.